**Choosing an image format for an MCP icon**

A server author who wants an icon format that every icon-rendering Model Context Protocol (MCP) client supports should pick PNG or JPEG. Revision 2026-07-28 of the specification makes `image/png` and `image/jpeg` (plus `image/jpg`) mandatory for any client that renders icons. WebP and SVG sit one level lower: `image/webp` and `image/svg+xml` are SHOULD-level recommendations, and handling SVG calls for security precautions on the client.